Three parts of Hana's real-estate assistant need data from the same server: the file suggestion menu, the listing viewer and the code that assembles prompts for Claude. She has pasted near-identical fetching code into each, and the copies have started to drift apart.

Her data is exposed as Model Context Protocol (MCP) resources, so one `read_resource` function in her Python MCP client can serve all three. The function takes a URI and fetches the resource it identifies:

```python
async def read_resource(self, uri: str) -> Any:
```

MCP client code is used by other parts of the application, and `read_resource` is a building block for them. Components call it to fetch document contents, list available resources or integrate resource data into prompts. With a `docs://documents` scheme, Hana's menu reads `docs://documents` for the document names, and her prompt builder reads a URI such as `docs://documents/report.pdf`.